**A code review flagged `"type": "between_tools"` in our Claude config as a typo. I inherited this file. Is it a real value?**

It's real. On Claude Sonnet 5.5 (`claude-sonnet-5-5`), adaptive thinking applies when the `thinking` parameter is omitted, and `between_tools` is how a Claude API request turns off up-front thinking, which is the thinking that comes ahead of the response. Two conditions apply. The `thinking` object takes no field other than `type`, and effort must be `high` or below.

```json
{
  "model": "claude-sonnet-5-5",
  "max_tokens": 1024,
  "thinking": {"type": "between_tools"},
  "output_config": {"effort": "medium"},
  "messages": [{"role": "user", "content": "Tag this ticket by product area."}]
}
```

If the reviewer suggests replacing it with `disabled`, decline: Claude Sonnet 5.5 answers that type with a 400 error.